`show_content` is the Claude Academy connector tool that displays one course, lesson, tutorial, or use case from Anthropic's learning site. In apps that support it, the item appears in the conversation as an interactive card that can be read with its images. Other apps receive the item's text and link, the same as with the connector's `get_content` reading tool. Claude usually shows the card when the user asks for the item itself, and it may request permission first.